**Appending role-tagged entries to a Claude API history in Python**

Because the Claude API stores no messages, an application grows its own history by one entry whenever the user speaks or Claude replies. Every entry is a dictionary with a `role` for the speaker and a `content` for the text. Two short Python functions handle the appending:

```python
def add_user_message(messages, text):
    user_message = {"role": "user", "content": text}
    messages.append(user_message)

def add_assistant_message(messages, text):
    assistant_message = {"role": "assistant", "content": text}
    messages.append(assistant_message)
```

To record a question from the user, call `add_user_message`. To record an answer from Claude, call `add_assistant_message`.